**`Mcp-Method` and `Mcp-Name` for existing clients**

`Mcp-Method` and `Mcp-Name` are the standard headers defined by SEP-2243, a Model Context Protocol (MCP) proposal for the Streamable HTTP transport, created 2026-02-04 and now Final. `Mcp-Method` mirrors `method` on all requests and notifications. `Mcp-Name` mirrors `params.name` or `params.uri` on `tools/call`, `resources/read` and `prompts/get` requests. Existing clients and SDKs must include them when using the MCP version that introduces them. The SEP calls this a minor addition: one or two new headers per message, next to headers clients already send, like `Mcp-Protocol-Version`.